Six problems commonly get a Zoom Marketplace app rejected. An app may request excessive OAuth scopes, lack handling for deauthorization (the event fired when a customer uninstalls it), or have a broken OAuth flow. It may also show poor error messages, have issues with its privacy policy, or ship features that do not function. That list of common rejection reasons is given by the Zoom plugin's Marketplace Publishing & ISV Guide, published in Anthropic's knowledge-work-plugins repository as partner-built content.